SAP HANA CLI, a Claude marketplace plugin that connects SAP HANA database tools to Claude Code, sets aside one of its eight capability categories for developer tools. Four items make up the category: CDS generation, code templates, test data and HDI container management. The listing illustrates the first item with the example request "Generate a CDS entity definition for my table".